Rung 4, first principles, is the lowest level of the hours ladder in the `quote-build` skill of Anthropic's Claude for Manufacturing plugin. It covers everything the higher rungs do not: library feeds, a similar part's routing, the estimator's judgement, or a feature path with no cutting data. A rung 4 figure always names what would firm it up, for example "a current routing, or plant SFM for 4140 with a 0.5 in carbide end mill". It is never presented as anything firmer than it is.